**The Claude Tag API says that a "network rule" blocks my credential's host, but this Bundle has no such rule. Isn't it only the same Bundle that matters?**

Other Bundles matter as well. On a credential request, the Claude Tag API (beta, Claude Enterprise organizations only) returns `credential_host_restricted` with status `400` when a domain entry blocks requests to one of the credential's hosts or its token endpoint, or holds them for approval. "Network rule" is the message's name for a domain entry.

That entry may live in any Bundle, including one attached somewhere else. A partial block is enough: an entry limited to certain methods or paths still triggers the error. Drop the host if the credential doesn't need it. Otherwise the blocking entry has to be found and changed.